Elena's team is pinned to Sonnet 4.6, and she wants the larger context window for a migration that touches hundreds of files. Colleagues on Sonnet 5 got it without any setup.

In Claude Code on Google Cloud's Agent Platform (formerly Vertex AI), Opus 4.6 and Sonnet 4.6 reach the 1M token context window when their `[1m]` variant is selected. Elena can select it in two ways.

The setup wizard, which walks through signing in to Agent Platform, offers a 1M context option whenever it pins Opus 4.6 or Sonnet 4.6. For a model she pinned by hand, she appends `[1m]` to the model ID:

```bash
export ANTHROPIC_DEFAULT_SONNET_MODEL='claude-sonnet-4-6[1m]'
```

The same suffix applies to a manually pinned Opus 4.6 ID.